Finding stock B-roll, rendering motion graphics, and composing and editing media are production tasks that Claude can perform through one connector in the Claude marketplace. Generating titles, scripts, clips and drafts of comment replies is part of the same set of workflows. According to its own marketplace description, the connector that provides all of these is vidIQ, which covers YouTube, Instagram and TikTok.